Reporting on active and inactive Zoom hosts is done through a path that says "users" rather than "hosts". The REST API Reports reference of the Zoom plugin, a partner-built Claude plugin in the anthropics/knowledge-work-plugins repository, gives the request as follows:

```bash
GET /report/users
```

That reference, which covers usage reports and analytics endpoints, labels the call the Active/Inactive Host Report.